**Q: If I give `/claude-api latency-optimize` a spending budget up front, will it still ask me before every single billed run?**

Not for runs that fit inside it. Nothing billed on the Claude API runs without your approval, but a budget you name acts as approval for every run within that amount. It covers nothing beyond it, so going over needs a fresh yes.

One boundary catches people out. The latency workflow can hand over to a sibling guide, such as `cost-optimize`, which handles spend. Agreeing to that handover only starts the other guide. Its sign-offs and its billed runs keep their own approvals, so expect to be asked again there.